Creating a credential for beta Managed Agents, or listing credentials, starts from a vault's ID, because credentials sit beneath vaults at `/v1/vaults/{vault_id}/credentials`. A POST to that path yields a `BetaManagedAgentsCredential`, and a GET yields a `BetaManagedAgentsCredentialsPageCursor`. The Anthropic TypeScript SDK mirrors the nesting in its method names, which are `client.beta.vaults.credentials.create` and `client.beta.vaults.credentials.list`.

```
client.beta.vaults.credentials.create(vaultID, { ...params })  // POST
client.beta.vaults.credentials.list(vaultID, { ...params })    // GET
```